Fast mode on Claude Fable 5.2 is requested with `speed: "fast"` in Messages API requests, but only on a platform or hosting option where fast mode is listed as available for the model. There, re-baseline cost against fast mode prices. Remove the setting on every other platform or hosting option and in Claude Managed Agents. Claude in Microsoft Foundry uses a `claude-fable-5-2-fast` deployment instead. The `fast-mode-2026-02-01` beta header isn't needed, and Claude API requests that include it keep working.